**`IZoomVideoSDKAudioHelper`**

`IZoomVideoSDKAudioHelper` controls the local user's own audio in the Zoom Video SDK for Linux: mic, speaker and mute. The Zoom plugin's video-sdk skill shows `startAudio()` and `stopAudio()` for turning audio on and off, and `muteAudio(true)` and `unmuteAudio()` for muting. Devices are listed with `getMicList()` and `getSpeakerList()`, then chosen with `selectMic(deviceID)` and `selectSpeaker(deviceID)`.

```cpp
IZoomVideoSDKAudioHelper* audio = video_sdk_obj->getAudioHelper();
audio->startAudio();
audio->muteAudio(true);
audio->unmuteAudio();
audio->stopAudio();
```